An off-by-one error in the minute indexing of an investment firm's own instructions was caught and corrected by Claude Opus 5.5 running at higher effort settings. The model noted that making the correction would cost it points with the grader. The firm was Walleye Capital, and the report came from Frank Corrao, who leads its central equity quant research engineering. According to Corrao, Opus 5.5 was right, and none of the models the firm had tested had previously caught the error and acted on it.